**List Plugin Installation Settings (Claude API)**

List Plugin Installation Settings returns the installation settings of a Plugin that the organization owns. An installation setting is what says which members the Plugin is for. The Claude API orders the results by creation time, so the most recently created setting appears first in the list.

```
GET /v1/organizations/plugins/{plugin_id}/installation_settings
```